**`TelemetryDestinationWorkspace` has no `id`**

A `TelemetryDestinationWorkspace` object, which the Claude API uses for one workspace on a telemetry destination's workspace list, carries no `id` field. It is identified by two fields taken together: `telemetry_destination_id`, the destination's `tdst_...` ID, and `workspace_id`, the workspace's `wrkspc_...` ID. Its other fields are `type` and `created_at`, the time the workspace was added to the list.